**`tool_use` blocks in an MCP sampling result**

A `tool_use` block expresses a tool call requested by the LLM during Model Context Protocol (MCP) sampling, where a server obtains generations through the client. Its fields are `type`, `id`, `name` and `input`. The client's result holds such blocks in a `content` array, next to `role: "assistant"`, the `model` name and `stopReason: "toolUse"`:

```json
{
  "role": "assistant",
  "content": [
    {"type": "tool_use", "id": "call_abc123", "name": "get_weather", "input": {"city": "Paris"}}
  ],
  "model": "claude-3-sonnet-20240307",
  "stopReason": "toolUse"
}
```

Tool use in sampling needs the client's `sampling.tools` capability. Sampling is deprecated as of protocol version `2026-07-28`, so new implementations SHOULD NOT adopt it.